A recruiter installed a plugin from her company's marketplace that connects Claude to an online applicant tracker. She has been exporting candidate lists and attaching them to her conversations, on the assumption that the live connection isn't available for quick questions.

The export step is unnecessary. In Chat in Claude Desktop on third-party (3P), Claude can use a remote MCP server that a plugin bundles. This holds for marketplace plugins and for user-added plugins.

Two conditions apply. The conversation has to load the plugin, because the bundled server is available in a conversation that loads it. And if the server requires OAuth sign-in, the user signs in first. The recruiter therefore completes the tracker's sign-in if it asks for one, then puts her question to Claude in a Chat conversation that loads the plugin.